Before adding a chat helper to her Python language-tutoring site, Priya searches for something to install so that Claude Code will know the current Claude API. She has set aside an hour for setup.

No setup is needed. The `claude-api` skill, an Agent Skill that gives Claude up-to-date API reference material and SDK documentation, ships bundled with Claude Code and requires no installation there.

It activates automatically in either of two situations she is likely to meet: she asks Claude to help build something with the Claude API, or her project already imports an Anthropic SDK, such as `anthropic` for Python. If she prefers to start it herself, she types the command in Claude Code:

```text
/claude-api
```

Priya can open her project and simply describe the chat helper she wants.